**Q: Who is OpenLens meant for?**

OpenLens, a listing in the Claude plugin marketplace, names two audiences: marketing agencies and brands. The listing describes the product as "Built for marketing agencies and brands doing generative engine optimization (GEO)." GEO is the abbreviation for generative engine optimization, and the engines that OpenLens covers are AI platforms: ChatGPT, Perplexity, Google AI, Gemini, Grok, Claude, and DeepSeek. For those agencies and brands, OpenLens measures how a brand appears in AI-generated answers.